A retailer generates product descriptions at high volume on Claude Sonnet 5.5, under custom rate limits on the Claude API. The plan is to point all traffic at Claude Sonnet 5.6 overnight, and the engineer asks whether new limits must be arranged first.

The existing ones apply. On the Claude API, Claude Sonnet 5.6 shares its rate limits with Claude Sonnet 5.5, and that includes any custom limits. Because the limits are shared, running the two models side by side doesn't give the retailer a second allowance.

The overnight cutover is the part to rethink. Claude Sonnet 5.6 has a ramp limit of its own, separate from the one for Claude Sonnet 5.5, so heavy traffic should be moved over gradually. The retailer can shift its description jobs in stages until the new model handles them all.